# Code review: moving beta Skills code to Anthropic PHP SDK 0.45.0

The change under review upgrades the Anthropic PHP SDK to version 0.45.0 (2026-08-31) and leaves this code as it was. Here `$skill` came from the beta Skills service's `retrieve()`.

```php
echo $skill->displayTitle;
echo $skill->latestVersion;

// Safe: refused while the Skill still has versions
$client->beta->skills->delete($skillID);
```

**The delete comment is now false.** Since 0.45.0, `$client->beta->skills->delete($skillID)` removes the Skill together with all of its versions. It used to refuse while any version existed, and that safeguard is gone. The return type also changed from `SkillDeleteResponse` to `Anthropic\Beta\Skills\BetaDeletedSkill`.

**Both properties were renamed.** `displayTitle` became `displayName`, including as the `create()` parameter, and `latestVersion` became `latestVersionID`.

```php
echo $skill->displayName;
echo $skill->latestVersionID;

// Deletes the Skill and every version of it
$deleted = $client->beta->skills->delete($skillID);
```

**Type hints need updating.** `create()`, `retrieve()` and `list()` now use `Anthropic\Beta\Skills\BetaSkill` in place of `SkillNewResponse`, `SkillGetResponse` and `SkillListResponse`. An import of `Anthropic\Beta\Messages\BetaSkill`, the container skill reference with `skillID`, `type` and `version`, must become `BetaContainerSkill`.

**Version lookups need a new key.** The `Version*Response` classes gave way to `Anthropic\Beta\Skills\Versions\SkillVersion` and `DeletedSkillVersion`. A version is addressed by its `skver_…` `id`, and the Unix-timestamp `version` property no longer exists.

These changes share one cause. In 0.45.0, `$client->beta->skills` and `$client->beta->files` stopped sending the `skills-2025-10-02` and `files-api-2025-04-14` headers and began returning the same shapes as `$client->skills` and `$client->files`, as `Anthropic\Beta\…` classes. Raw HTTP requests that still send those headers keep receiving the beta shapes.